**Q: I report on Claude Code adoption every month using the Claude Console numbers. If we move to Claude Enterprise, do I lose them?**

The core usage analytics exist on both: lines of code written, acceptance rate and daily active users. The spend figure differs. Claude Console shows daily spend, whereas Claude Enterprise shows month-to-date spend per member, found in Organization settings under Usage.

Contribution metrics are also available on both sides. On Console they come via the Claude Code Analytics API. Claude Enterprise shows pull requests created and lines of code committed with Claude Code assistance. The spend portion of your report is the part to rework after the move.